An audience, a scope, an access policy and any custom claims intended for matching all belong on an Okta authorization server when setting up Claude API Workload Identity Federation. The default server can hold them, or a new custom authorization server can be created. These settings cover one half of the Okta work. The other half gives the workload its identity: a service application for OIDC machine-to-machine use, which generates a Client ID to record. In the Okta Admin Console, that app integration type is called **API Services**.